# How to Write and File a SOX Control Test Workpaper

A workpaper is the written record of one control test. The audit-support skill in Anthropic's finance plugin, which supports SOX 404 testing of internal controls over financial reporting, says that every test should be documented in five parts.

1. **Identify the control.** Record its number or ID, describe what is done, by whom and how often, and state its type (manual, automated or IT-dependent manual), its frequency, and the risk and assertion it addresses. Completeness and accuracy are examples of assertions.
2. **Set out the test design.** State the objective, write step-by-step procedures, describe the evidence you expect to see if the control is effective, and give the sample selection methodology with its rationale.
3. **Record the execution.** Describe the population and its size, note the method and the items selected, mark each item pass or fail with the specific evidence examined, and describe every exception fully.
4. **Conclude.** Give an overall assessment of effective, deficiency, significant deficiency or material weakness. Add the basis for it, the impact of any exceptions and, if applicable, the compensating controls considered.
5. **Sign off.** Enter the names of the tester and the reviewer, each with a date.

For filing, the skill suggests a SOX Testing folder with a subfolder for the year, divided by control area: Scoping and Risk Assessment, Revenue Cycle, Procure to Pay, Payroll, Financial Close, Treasury, Fixed Assets, IT General Controls, Entity Level Controls, and Summary and Conclusions. A revenue workpaper goes in Revenue Cycle, one per control, beside the control matrix, walkthrough documentation and supporting evidence. Summary and Conclusions holds the Deficiency Evaluation and the Management Assessment.

The skill gives no audit or legal advice, and a qualified financial professional should review the finished workpaper.